**An unfinished account move and two empty fields**

Samir, a systems administrator at an architecture practice, is puzzled by one row in his export of colleagues' saved Claude instructions. An architect uses standing instructions every day, yet both of her fields are `null`. She recalls starting to move her account's data into an organization in August 2026 and abandoning the process halfway.

That start date explains it. The Claude Compliance API endpoint `GET /v1/compliance/organizations/{org_uuid}/user_preferences` (beta, Enterprise organizations only) withholds both the "Instructions for Claude" text and the Cowork "Global instructions" text for a member who started moving their account's data into an organization before September 1, 2026 (UTC). The rule applies even if the move didn't finish.

The endpoint treats her as having set neither value. Samir sees her row only because he passed `include_unset=true`; the default list would leave her out.